**Q: I figured the healthcare companies that adopted Claude Tag began quietly, with a few people trying it in DMs. Is that how Insight Health, Tennr, and Medallion did it?**

They did the opposite. According to Anthropic's September 14, 2026 article "How healthcare organizations use Claude Tag," all three companies worked in open threads rather than direct messages (DMs), so the whole team could review the work and pick up context. They started in engineering, product, ops, or recruiting channels, with one or two connectors, meaning links to tools or data that Claude can use. Claude Tag is the beta product that brings Claude into Slack as a teammate, and admins can disable DMs and scope connectors per channel.